**Client View in the Zoom Meeting SDK for Web**

The Zoom Meeting SDK for Web offers a mode called Client View, which embeds a full-page Zoom meeting in a web application. Client View takes over the page and renders an interface identical to the Zoom Web Client. The partner-built Zoom plugin in the GitHub repository anthropics/knowledge-work-plugins documents this mode in a skill named `zoom-meeting-sdk-web-client-view`, which describes Client View as best for quick integration with the standard Zoom UI and minimal customization.

That skill is marked `user-invocable: false`. It lists five triggers: "meeting sdk client view", "zoommtg", "full page zoom ui", "password" and "preparewebsdk".

All work in Client View goes through one object, `ZoomMtg`, a global singleton, meaning that a single shared instance serves the page. Its API is callback-based: a call such as `ZoomMtg.init()` or `ZoomMtg.join()` receives a `success` function and an `error` function as part of its options. Events are handled with `inMeetingServiceListener()`.

A project that uses npm obtains the object in two steps. First the package is installed:

```bash
npm install @zoom/meetingsdk --save
```

Then the singleton is imported by name:

```javascript
import { ZoomMtg } from '@zoom/meetingsdk';
```

One spelling detail is characteristic of Client View. The meeting password given to `ZoomMtg.join()` goes in a parameter called `passWord`, with a capital W, as in `passWord: passWord`.